If Sentry should be available to Claude in only some workspaces or channels, work that out before saving the connector in Claude Tag. Saving takes effect immediately and everywhere when the credential is the first one for that service: all workspaces and channels get it at once. This behavior applies to a first credential added from Organization settings > Claude Tag > Claude's connectors.